Following an old tutorial, Ravi typed the command that lists which tools Claude may use and then went hunting in a config file for his allowed-tool list. The tutorial no longer matched what he saw.

The tutorial predates Claude Code 1.0.7, which reorganized this area in three ways. The `/allowed-tools` command was renamed to `/permissions`. Two settings, `allowedTools` and `ignorePatterns`, were migrated from `.claude.json` to `settings.json`. And the `claude config` commands were deprecated in favor of editing `settings.json` directly.

So on 1.0.7 or later, Ravi opens the permissions command inside a session:

```
/permissions
```

To change his allowed tools or ignore patterns, he edits them in `settings.json`, which is where they now live, and he stops reaching for `claude config`.